# How to Turn Claude's Search Result Citations into Links (Claude API, Python)

This procedure is for an app that sends documents to Claude as `search_result` blocks, each with a `source`, a `title`, the document's text and `"citations": {"enabled": True}`.

**1. Send the question as the user asked it.** Adding "cite your sources" is unnecessary. Wherever Claude's answer draws on a search result with citations enabled, Claude attaches a citation without being told to.

**2. Walk through the text blocks.** The Claude API returns the answer in several text blocks. A block that uses a search result has a `citations` list alongside its text:

```python
{
    "type": "text",
    "text": "You can start a return from the Orders page.",
    "citations": [
        {
            "type": "search_result_location",
            "source": "help.example.com/returns",
            "title": "How to return an item",
            "cited_text": "Start a return from the Orders page. Returns are free.",
            # ...plus a few fields that locate the quote in your search results
        }
    ],
}
```

**3. Read each citation.** The type `search_result_location` marks a citation that comes from a search result. Its `cited_text` is the quote from your document, while the block's `text` holds Claude's own words. A few more fields locate that quote within the search results you sent.

**4. Build the link.** Point the link at `source` and label it with `title`. Both values are the ones your app supplied in the search result block, so if you put an article's web address in `source`, that address comes back in the citation.

**5. Show the link beside the text it supports.** With two articles cited, the customer might see:

> You can start a return from the Orders page (How to return an item). Your refund arrives within 5 business days (When you get your refund).